HR systems and general ledgers do not always use the same cost-center codes, which matters when Claude Cowork matches headcount records by cost center. The way to cover those cases is to put a reference file in the working folder alongside the Workday export, headcount plan, and payroll register. That file is the cost-center crosswalk, for example `cost-center-map.csv`.